**Why `downloads.example.com` needs its own entry**

A developer who serves a Claude connector's files from `downloads.example.com` must list that host by itself, even after entering `*.downloads.example.com`. The wildcard is approved when the developer owns the domain and controls all names beneath it. Hosts on the MCP server's domain need nothing beyond the request, while hosts on a different domain of the developer's need their website or documentation to show ownership. All three cases apply one test, whether Anthropic can confirm control, for approving hosts for file transfers, a feature on an experimental MCP extension.